**We'd like to see who was in a Zoom Video SDK session, pull QoS data for them, and check sharing activity. Where does all that live?**

All of it is under the session's `users` path, and every call is a GET. The base path lists the session's users. Adding `/qos` lists QoS for the session's users as a group, while putting a `userId` before `/qos` returns QoS for one person. The `/sharing` path returns sharing/recording details.

```
GET /videosdk/sessions/{sessionId}/users
GET /videosdk/sessions/{sessionId}/users/qos
GET /videosdk/sessions/{sessionId}/users/{userId}/qos
GET /videosdk/sessions/{sessionId}/users/sharing
```

The matching Zoom Video SDK API operation IDs, in that order, are `sessionUsers`, `sessionUsersQOS`, `sessionUserQOS` and `sessionParticipantShare`.